**In my essay-editing app on Claude Opus 5.6, won't the "aim for about 70%" length instruction gut a student's application essay? And does the limit stick to later replies?**

Anthropic's sample system prompt text for strict limits handles both cases. After telling Claude Opus 5.6 to aim for about 70% of a maximum count, it continues:

```text
When you edit the user's own text or write a piece for a form or application, stay just under the limit instead. A limit given with one request covers only that reply, and one set for the whole conversation holds for later replies until the user asks for something longer.
```

An application essay falls under the exception, so the target is just below the limit. A cap attached to that one essay request ends with that reply. A cap the student sets for the whole conversation lasts until they ask for something longer.